A field called `reason` says little by itself. On a science museum's exhibit-label tool, written in Ruby, it should hold a number's mathematical importance, and the developer has been explaining this in a long prompt paragraph far away from the field definition.

The Claude Ruby SDK can place that explanation in the schema. When a structured outputs model (a subclass of `Anthropic::BaseModel` describing the JSON Claude should return) declares a field, the `doc:` keyword attaches a description to it, which makes the generated schema more informative:

```ruby
class FamousNumber < Anthropic::BaseModel
  required :value, Float
  optional :reason, String, doc: "why is this number mathematically significant?"
end
```

The keyword comes after the field's name and type on the declaration line. The museum's developer moves the guidance out of the prompt and keeps it beside `:reason`, so the field and its description are edited together.